An in-house lawyer has just been handed a complaint with six counts and wants a checklist of what the plaintiff must prove on each. The claim-chart skill in the litigation-legal plugin of Anthropic's claude-for-legal repository includes a file, `element-templates.md`, with baseline element lists for common civil causes of action, among them securities, antitrust, employment and trade secret/IP claims.

She cannot treat those lists as final. The file states: "These are a baseline, not the controlling law." The pattern jury instruction in her jurisdiction, such as CACI in California or NYPJI in New York, or the governing statute controls. She picks the template matching each count, confirms whether her jurisdiction adds, drops or rewords any element, and edits the list before mapping. The chart's `_elements` sheet then records the template used, the instruction or statute consulted, and any modifications.